Two values determine where the trace of a Claude Managed Agents session is found: the workspace of the API key and the ID of the session. A key in the Default workspace uses the literal word `default`, while a key outside it requires the workspace ID in that position. Both values go into the trace URL on `platform.claude.com`. This Ruby snippet keeps the workspace in a variable and takes the ID from a session made with `client.beta.sessions.create`.

```ruby
workspace = "default" # use the workspace ID if the key is not in the Default workspace
puts "https://platform.claude.com/workspaces/#{workspace}/agents/sessions/#{session.id}"
```